Fatima, a data engineer, notices that her repository's `AGENTS.md` conventions reach her main Claude Code conversation but not the Explore agent. She wonders whether the file is being treated as second-class.

It is being treated exactly like a project `CLAUDE.md`. Each instruction file has a kind, such as `managed` for the organization's file or `project` for the project's. For an agent that omits project instructions, the Claude Code engine keeps only the `managed` files. Those agents are Explore, Plan and any custom agent with `omitClaudeMd`.

The built-in agents-md plugin adds `AGENTS.md` as a `project` file, so everything downstream sees a project instruction file: the same place in the context, the same framing, the same omission rules and the same announcement. Renaming her file to `CLAUDE.md` would leave Explore without it just the same.